**Who can access inputs and outputs under EFS**

Once Enterprise Frontier Safeguards (EFS) is live with a customer's own bucket, access to that customer's inputs and outputs is limited to Anthropic's automated safety monitoring, which searches many requests for misuse patterns. Staff at Anthropic do not access the data, and neither do staff at the cloud provider. Among the EFS guarantees, Anthropic lists this one as "No operator human review."